Two months after his team began writing plans before code, Kenji is asked whether the habit is paying off. So far he has only impressions from stand-ups.

Claude Academy's AI-native SDLC playbook gives four measures for the Claude Code plan mode play, where Claude drafts a plan that is approved and committed as `plan.md` before implementation. The leading indicators are the share of changes that merge from the first implementation pass and the time from plan approval to merged PR, with the required data found in the PR metadata. The lagging indicators are rework cycles per change, again from the PR metadata, and how often the merged diff still matches the committed `plan.md`. Kenji can take the first three from his team's pull request metadata and get the fourth by comparing merged diffs with their plans.